A workload identity pool, with a provider inside it, is the Google Cloud prerequisite for a Claude Tag Google Cloud identity connection: it is where Claude exchanges its short-lived identity token. The pool can be created in any Google Cloud project, and that project doesn't have to own the resources. Workforce identity pools aren't supported. The setup also requires granting IAM roles on the resources Claude will use, and the admin should know which Google API hosts Claude will call, such as `storage.googleapis.com`.